**From a question in words to a tool input**

A user can phrase arithmetic in plain English and still reach a tool that expects symbols. The Claude Cookbook calculator recipe, published April 3, 2024 with Python code that names `claude-opus-4-1` as its model, sent this call through its helper function for the Claude API:

```python
chat_with_claude("What is 15910385 divided by 193053?")
```

Claude replaced the words "divided by" with `/` and produced this tool input:

```text
Tool Input: {'expression': '15910385 / 193053'}
```

That shape came from the tool's input schema, which declares one required string property, named `expression`.